**Sandboxes started fine. Does that prove they have no DNS access?**

*I know self-hosted Claude Managed Agents sandboxes on Kubernetes refuse to start when they can reach blocked addresses. Mine come up, so I take it cluster DNS is closed to them.*

That conclusion isn't safe. The startup checks, which each sandbox runs to see whether it can connect to addresses that should be blocked, can miss cluster DNS access granted by a network policy, such as one that gives DNS to all pods. The access matters in `closed` and `gateway` egress modes, because lookups can carry data out.

Run the separate DNS checks described in the documentation inside your release archive. Do so at install time, and again each time your network policies change.